The Cyber Verification Program (CVP) extends to third-party platforms powered by Claude, with two of its three tiers. Defense Access and Red Team Access are available there, and Specialized Access is not. To get started, a user reaches out to the platform itself in order to link their account and apply for access.